Recovery, least privilege, and encryption each have a matching measure for teams that keep Zoom Video SDK recordings in their own Amazon S3 bucket. For recovery, turn on bucket versioning. For least privilege, audit IAM roles on a regular basis. For encryption, enable S3 encryption with SSE-S3 or SSE-KMS. All three are among the security best practices for Bring Your Own Storage (BYOS) in the partner-built Zoom plugin's BYOS guide, found in Anthropic's knowledge-work-plugins repository.